A sales analyst at a company on Claude's Enterprise plan wants a copy of her own chats. A friend with a personal account told her where to click, but her privacy settings show no such button.

The "Export data" button appears for Team and Enterprise members once an owner turns on the "Allow members to export their own data" setting for the organization. When the button is missing, the analyst should ask an owner whether that setting is on. After it is enabled, she follows the same steps as individual users: open Settings > Privacy on the Claude web app or Claude Desktop, click "Export data", and use the download link that arrives by email. Primary Owners are the exception, since they don't see this button in their personal settings.